**Rejected or retained requests to Claude Opus 5.6 on Amazon Bedrock**

A rejection from Amazon Bedrock when Claude Code sends a request to Claude Opus 5.6 is the expected result for an account that has retention turned off and hasn't been confirmed for zero data retention. An account that turned retention on earlier, such as to run Claude Fable, sees the other outcome: its prompts and responses are kept once Claude Code moves to Opus 5.6. What separates the two cases is the account's Amazon Bedrock data retention setting.